While drafting test sets for a home-renovation advice chat on the Claude API, a developer writes one "everything on" row. It includes a way to stop re-sending the conversation on every turn, along with another change that can't run beside it.

The first change is message threads, and a message thread excludes certain other changes. In a measured latency search, where many speed changes are weighed on an eval, a combination is a set of changes switched on together. Changes that can't run together go in alternative combinations, never in the same one. The developer checks what a message thread excludes and splits the row in two: one combination has message threads on, and the other has the excluded change on. Both run on each model, effort and thinking configuration carried forward, and their results land in the same table.